**What's the reliable way to alert our review channel whenever a plugin we haven't seen before shows up in Claude Enterprise?**

Diff the IDs. With the Plugins API (Claude Enterprise organizations only), fetch the full list from `GET /v1/organizations/plugins`, collect every `id`, and compare that set with the one saved from your previous run. Any `id` missing from the earlier set is new to you.

```python
client = anthropic.Anthropic()

current_ids = {plugin.id for plugin in client.organization.plugins.list(limit=20)}
new_ids = current_ids - previous_ids  # previous_ids: saved from the last run
```

This Python SDK loop fetches further pages automatically. Avoid using the `created_at[gt]` filter as a shortcut. A plugin might enter the list with a `created_at` earlier than the time of your last listing, and a timestamp cutoff would skip it.